**After a federation rule loses its default scope**

If someone edits the Workload Identity Federation rule for your app's operator service account so that it no longer grants `workspace:developer`, tokens from that rule can't check or unlink Linked billing customers. The refusal looks identical to the one for a missing credential or an invalid one: the status check (`GET /v1/user_profiles/{id}`) and the unlink endpoint (`POST /v1/user_profiles/{id}/unlink`) answer all three situations with HTTP `401`. Linked billing is part of Claude Platform OAuth, which is in beta, and its endpoints, parameters, and behavior can change.